**Which folders a reviewer needs**

A game studio runs a Claude-powered character chat and keeps the workspace's safety data in its own Google Cloud Storage bucket. The platform developer has been asked to get three colleagues ready to examine cases and answer them, and wants the exact list of permissions.

The studio is using customer-owned storage in Enterprise Frontier Safeguards (EFS), which is in beta on Claude Platform. Anthropic Human Review is always off under EFS, so the studio's own team reviews the cases, which are called Safety Cases.

Reviewing requires two permissions, list and read, on the files under five folders inside the folder named after the studio's Anthropic organization ID:

- `transcripts/`
- `review-cases/`
- `review-summaries/`
- `review-notices/`
- `review-responses/`

Responding to a case takes one more permission: creating files under `review-responses/`. A colleague with only list and read access can study a case but can't submit a response.